**Q: I came across something called Abo Fles Pane in the Claude marketplace. Can I just add that one and use it by itself?**

No. Abo Fles Pane is a plugin listed in the Claude marketplace, and its listing describes it as a companion of a separate plugin called Abo Fles, which it needs. Without the Abo Fles plugin, Abo Fles Pane is missing what it depends on to work. What Abo Fles Pane contributes is a pane, meaning a panel that sits beside your chat, made for Abo Fles. So two plugins are involved: Abo Fles itself, and Abo Fles Pane, which adds the side pane and requires the first one.